**How to run, review and share a backtest with TextToQuant in Claude**

TextToQuant is a Claude marketplace plugin for backtesting, which means testing trading rules on real market data. The steps below follow one strategy from description to shared report.

1. **Describe the strategy in plain English.** State the asset, the timeframe, the rules for entering and exiting, and the stops and targets. Backtests can cover crypto, forex and equities.

2. **Let TextToQuant translate and run it.** The plugin parses the wording into exact rules, carries out the backtest and sends back a graded report. Its tool list includes `explain_parse` and `explain_grade`.

3. **Read the full report.** It contains a price chart with trade markers, equity and drawdown, the trade ledger, Monte Carlo and the metrics board. The tools `get_backtest`, `get_backtest_data`, `get_analysis` and `custom_benchmark` are among those listed for backtest work.

4. **Rerun as needed.** Backtests can be run again from Claude. The listed tools also include `edit_backtest`, `cancel_backtest`, `compare_backtests`, `get_iterations` and `diff_iterations`.

5. **Take the result elsewhere.** A strategy can be exported to Pine Script, and the plugin lists a tool named `export_pine`. Any run can also be shared as an interactive report, which is public.

Apart from individual backtests, TextToQuant users can scan the crypto market and set alerts from Claude.